`ToolPermissionContext` is the dataclass that the Python Agent SDK passes to tool permission callbacks. It has ten fields:

```python
@dataclass
class ToolPermissionContext:
    signal: Any | None = None  # Future: abort signal support
    suggestions: list[PermissionUpdate] = field(default_factory=list)
    tool_use_id: str | None = None
    agent_id: str | None = None
    blocked_path: str | None = None
    decision_reason: str | None = None
    title: str | None = None
    display_name: str | None = None
    description: str | None = None
    auto_mode_unchecked: bool = False
```

The first field, `signal`, is only reserved for future abort signal support. The last, `auto_mode_unchecked`, defaults to `False` and requires Python Agent SDK 0.2.194 or later. `suggestions` defaults to an empty list, and the other fields default to `None`.